One URL and one signature check serve every kind of request that Anthropic sends to an Inference hooks AI security server, a service only Claude Enterprise organizations can set up. Prompt frames, frames listing Claude's tool calls, and frames about uploads (file checks, in beta) share headers and signing. Their bodies differ: tool call requests keep the prompt frame's top-level fields, whereas upload requests drop `messages` and `model` and add a `file` object. The server tells them apart by `type`, which reads `"tool_call"` or `"file"` for those two frames.